**A conversation between two engineers about tool handling on the Claude API**

**Priya:** Our order-lookup assistant calls tools through the Claude Messages API. I wrote the loop by hand with the Python SDK, using our own `execute_tools` helper:

```python
def complete_tool_workflow(client, user_query, tools):
    messages = [{"role": "user", "content": user_query}]
    while True:
        response = client.messages.create(
            model="claude-opus-5-6",
            max_tokens=1024,
            messages=messages,
            tools=tools,
        )
        if response.stop_reason == "tool_use":
            tool_results = execute_tools(response.content)
            messages.append({"role": "assistant", "content": response.content})
            messages.append({"role": "user", "content": tool_results})
        else:
            return response
```

**Tomas:** The order is right. When `stop_reason` is `tool_use`, Claude is calling a tool, so you run it, append the assistant content, and then append the results as a user message. For most use cases, though, the SDK tool runner does this with much less code. It executes the tools and manages the `tool_use` loop, result formatting and retries.

**Priya:** We plan to add an async tool next month. Will switching to the tool runner cover that?

**Tomas:** It won't. Async tools are unsupported in the tool runner and in your function. Yours returns at the first response whose `stop_reason` isn't `tool_use`, and an async call can still be in progress at that moment. You will need a loop built specifically for async tools.

**Priya:** My `else` branch also returns everything else as final. What about a `refusal`?

**Tomas:** That value means Claude declined to respond. The caller can read `stop_details` and retry the refused request on a fallback model, either server-side or in our client code. If we ever enable Resumable Messages, which are in beta, we follow their steps for `tool_use` and `refusal` instead.